**What does a custom tool definition need to contain when I call the Claude API?**

Three fields. A user-defined tool, meaning one you describe to Claude and run yourself, has a `name`, a `description`, and an `input_schema`. The `input_schema` is a JSON Schema for the inputs the tool accepts. Here is a complete weather tool:

```json
{
  "name": "get_weather",
  "description": "Get current weather for a location",
  "input_schema": {
    "type": "object",
    "properties": {
      "location": {
        "type": "string",
        "description": "City and state, e.g., San Francisco, CA"
      },
      "unit": {
        "type": "string",
        "enum": ["celsius", "fahrenheit"],
        "description": "Temperature unit"
      }
    },
    "required": ["location"]
  }
}
```

In this definition `location` is mandatory because it appears in `required`, while `unit` is optional and limited to two values. Note that the schema goes under the key `input_schema`.